`https://api.anthropic.com/v1/organizations/claude_tag` is the start of every path in the Claude Tag API, a beta for organizations on a Claude Enterprise plan. Requests send `x-api-key`, `anthropic-version: 2026-10-21` and `anthropic-beta: experimental-claude-tag-2026-10-21`, and those with a body add `content-type: application/json`. Without the `anthropic-beta` header, every endpoint returns `404`. This request creates a bundle and shows all four headers:

```bash
curl -X POST \
  "https://api.anthropic.com/v1/organizations/claude_tag/bundles" \
  -H "content-type: application/json" \
  -H "x-api-key: $ANTHROPIC_API_KEY" \
  -H "anthropic-version: 2026-10-21" \
  -H "anthropic-beta: experimental-claude-tag-2026-10-21" \
  -d '{"display_name": "Support tools"}'
```